**Dropping an old skill version**

Removing one version of a skill on Claude Platform requires both identifiers in the URL: the skill's ID and the version. A `DELETE` to `/v1/skills/{skill_id}/versions/{version}` does the job, and the Claude Skills API names it DeleteVersion. A developer who wants to inspect that version beforehand sends `GET` to the same address, which is GetVersion. No `anthropic-beta` header is involved in either call, because the Skills API is not in beta.